Two pitfalls affect analytics once members of an Enterprise organization have the unified Claude experience, where chat and Claude Cowork usage is reported as "Chat and Cowork unified". First, that usage is left out of the Top skills and Top connectors cards on the admin dashboard in claude.ai. Second, summing the per-product user numbers is the wrong way to get a headcount. For the number of people, an administrator reads the overall active users figure.